Precise brand matching, and color fidelity that holds across different systems, are the stated aims when Anthropic's palette is applied to an artifact. The method is to use RGB color values, set by way of python-pptx's `RGBColor` class. Anthropic's brand-guidelines skill, published in the anthropics/skills repository on GitHub under the title "Anthropic Brand Styling", works this way when applying the company's colors.